**`requires_action` constrains where `system.message` can go**

`requires_action` is the stop reason of an idle Claude Managed Agents (beta) session that has pending tool events for the application to resolve. In that state, a `system.message` event (system-level context, on supported models) must trail a tool result event, and both must be in one request. Sessions with async tools, where the agent calls tools from scripts it writes, have another option: they can accept a `user.message` with the `system.message` following it.